A quality director at a regional hospital hears a vendor pitch that mentions combining software with nurses' judgment, and she wants to know who Carta Healthcare is and what it means by that. Anthropic's case study describes Carta Healthcare as a medium-sized healthcare company in North America that uses the Claude Platform, with AWS as its partner. The company began with a frustration at Stanford Children's Hospital, where slow, manual data collection was holding back progress. From that came the idea of pairing AI with clinical expertise so that clinical data abstraction, the work of pulling registry answers out of medical records, becomes faster, higher in quality and lower in cost. Carta Healthcare calls this pairing "hybrid intelligence."